**Q: I'm new to this. Is "time to first token" the same as how long a user stares at a blank screen in my Claude app?**

They are separate measurements, and they can point in opposite directions when you compare Claude models. Time to first token (TTFT) is the wait until the model's first token. Time to first visible output is the wait until something appears that the user can see. A model that thinks before its first output spends time on that thinking first, so its visible output arrives later even when its TTFT is the shorter one. If the blank screen is the problem you are solving, time the first visible output for each candidate model. A TTFT comparison alone can lead you to the model that leaves users waiting longer.